`zoom` and `screenshot` are the image-returning tools of the beta computer toolset (`computer_toolset_20260801`) in the Anthropic Python SDK, and the SDK never resizes the images they return. An image that exceeds the model's image limits is rejected by the API, so the driver you write has to keep its captures within those limits. For `zoom`, capture the requested region at display resolution; do not cut it out of the scaled screenshot.